**I thought `tool.call` caught every tool use, yet my mod never sees the advisor tool being called. Where do those calls show up?**

Some tool calls, such as calls to the advisor tool, are run by the API itself during a request. Claude Code doesn't run them, so neither a `tool.call` hook nor a `tool.check` hook fires. To see them, read `result.serverToolUses` in a `turn.step` hook, which runs for each model request. The field requires Claude Code v2.1.290 or later and is absent when the response contains no such calls.

```javascript
on('turn.step', async function* ($, e, next) {
  const result = yield* next(e)
  if (result.serverToolUses) $.ui.log('The API ran tools during this request')
  return result
})
```